**Q: How can I find out which Claude models need special approval, and whether a given one is offered on our cloud provider?**

Start with Anthropic's Covered Models page. Some Claude models are restricted: they're available only through limited access programs such as the Cyber Verification Program, and Covered Models lists them.

Platform availability is a second lookup. Each model's own page lists the platforms that model is available on. An admin moving a Claude Enterprise organization to Claude Desktop on a cloud provider can use Covered Models to spot which restricted models the organization depends on, then check each model's page to confirm that the chosen provider is listed.